Having signed in from the terminal with `ant auth login`, a developer of a genealogy note-summarizer assumes the Java program still needs a key copied into a config class. She starts writing a loader for it.

The loader is unnecessary. In the Anthropic Java SDK, `AnthropicOkHttpClient.fromEnv()` resolves credentials from the environment, and a profile created by `ant auth login` is one of the three things it can use. The other two are the environment variables `ANTHROPIC_API_KEY` and `ANTHROPIC_AUTH_TOKEN`.

```java
import com.anthropic.client.AnthropicClient;
import com.anthropic.client.okhttp.AnthropicOkHttpClient;

AnthropicClient client = AnthropicOkHttpClient.fromEnv();
```

The same line therefore serves her machine, where the login profile exists, and a teammate's machine, where `ANTHROPIC_API_KEY` is set. It is the preferred setup for local development, since the Claude credentials stay out of the code.